**Experiment notebook: one afternoon on a Claude API research agent**

*An illustrative log for an agent that makes several Claude API calls per task.*

**13:00.** The application logs hold no timings, so "today's speed" goes into the report as "not measured yet". It doesn't need its own session, because every timed run measures the current setup beside the change under test.

**13:15.** Four candidates, each matched to the cheapest route that can see it:

| Candidate | Why | Route |
|---|---|---|
| Prefetch documents the application already knows about | Changes what the model sees across a task | The whole eval |
| Move static content first for prompt caching | Caching, a shorter prompt and per-call settings show on one request | One request shape with a timing probe |
| A longer cache duration for quiet spells | Acts on the shape of traffic | The logs |
| A limit on long work | A limit fires or doesn't | A count on recorded runs |

**13:40.** The owner approved the spend. For the caching probe, old and new alternate inside one run on identical inputs. The cache is warm first, and the client sees what production sees.

**14:30.** The prefetch goes through the eval, the project's quality test suite, under the same interleaved arrangement.

**16:00.** Status tags so far:

- Prefetch: *measured*, since it was both timed and checked on the eval.
- Caching reorder: *quality not checked*, since it was timed and nothing more.
- Cache duration and the limit: *proposed*, since neither has been examined yet. The first needs request logs from the platform team.